**Deciding which prompting technique a task needs**

To pick a technique, check clarity before anything else and fix an unclear request first. After that, the task decides. Simple work stays with the basics of specificity, clarity and context. Formatting needs point to examples or prefilling (controlling how the reply begins). Complexity suggests prompt chaining, which splits work across separate prompts. Reasoning points to extended thinking, Claude's feature that automates structured reasoning, where it is available, or to chain of thought prompting. These five checks form the decision framework in Anthropic's November 10, 2025 guide "Best practices for prompt engineering for 2026."